**The cheap flight to the wrong airport**

A low fare can mislead a traveller when the plane lands at the wrong airport and getting into town adds to the bill. Counting bags, airport transfers and an Uber ride into the city gives a price for the entire trip. The LetsFG plugin for Claude, listed in the Claude marketplace, says it adds up these costs for the flights it compares.